Wei tidied the script in his dice panel by moving the line that links up with the host to the very top. Now the first roll doesn't appear, and the panel keeps its placeholder text.

The panel is an MCP App, UI that an MCP server renders inside a Claude conversation, and its JavaScript uses `App`, the MCP Apps SDK's browser client. `await app.connect()` performs the handshake with the host. The `app.ontoolinput` and `app.ontoolresult` handlers must be set before that call so that the first tool-input and tool-result notifications aren't missed.

```js
const app = new App({ name: "Dice View", version: "1.0.0" });
let lastArgs = { sides: 6, count: 1 };

app.ontoolinput = ({ arguments: args }) => { if (args) lastArgs = { ...lastArgs, ...args }; };
app.ontoolresult = show;  // show is his function that draws the result
await app.connect();      // handshake comes last
```

Wei moves `connect()` back below the two assignments.